The Claude Console's **Logs** page (https://platform.claude.com/messages/logs) lists Messages API requests on the Claude API from the last 30 days. Open a request there, and if it carried a user profile ID, the `uprof_` value identifying an end customer, the ID appears as **User profile**. Four kinds of traffic are absent from the page: batch, Claude Code, Claude Agent SDK and Claude Managed Agents requests.